**Decision guide: daily mode or topic mode for /brief in Claude Cowork**

The `/brief` skill that ships with the Legal plugin for Claude Cowork works in two modes. Which one fits depends on whether you need your day sorted or one question answered.

**Choose daily mode when the problem is morning triage.** Daily mode produces one short memo listing what's due today, what's new, and what's urgent, drawn from your inbox, tracker, and chat. Put it on a scheduled task, which runs at the time you set so that you don't type the same prompt each day. You can create the task by opening **Scheduled** in the sidebar and adding a new one, or by asking Claude:

```
Set up a scheduled task for every weekday at 8am: read my Gmail, issue tracker, and Slack and run /brief in daily mode to write a memo with what's due today, what's new, and what's urgent.
```

One condition applies. When the scheduled task uses a folder on your computer, that computer has to be on and awake with the Claude desktop app open, so Claude can reach the folder.

**Choose topic mode when a specific question lands.** Topic mode runs on demand and returns a cited answer in minutes. There is no need to explain where your reviews are kept, since it is the same skill and already knows. The prompt is just the question:

```
/brief does [the new request] change our conclusion on [the prior review]?
```

The modes work together: the schedule is set up once, and a topic brief is run per question.